# Questions and Answers: Where Tool Options Go in the Beta Claude Messages API

**Why does `type` show up at two levels of a browser toolset entry?**

At the top level, `type: "browser_toolset_20260801"` identifies the entry as the browser toolset. Inside `configs`, `type` is the name of one member of the browser tool family, and its value holds that member's config overrides.

```json
{
  "type": "browser_toolset_20260801",
  "configs": {"type": null, "hover": null}
}
```

**Which other member names can be keys in `configs`?**

Besides `type` and `hover`, the list includes `key`, `hold_key`, `double_click`, `find`, `form_input`, `file_upload`, `get_page_text`, `javascript_exec` and `close_tab`. None is required, and each accepts null.

**Does each browser member need its own entry in `tools`?**

No. A single `tools[]` entry declares the entire family. It also goes without the `name` field that bash and code execution entries carry. Its optional fields include `configs` and `cache_control`.

**How are bash options set?**

They sit directly on the entry. Both `bash_20241022` and `bash_20250124` take `allowed_callers`, `cache_control`, `input_examples` (an array of maps) and two booleans, `defer_loading` and `strict`. All five are optional.

```json
{"type": "bash_20241022", "name": "bash", "defer_loading": true}
```

**Is the code execution tool configured the same way as bash?**

Almost. All of its versions accept `allowed_callers`, `cache_control`, `defer_loading` and `strict` on the entry itself. The difference is `input_examples`, which no code execution definition lists.